`create_subscriber`, `add_subscriber_to_form` and `add_subscriber_to_sequence` are three of the tools in the Kit MCP, which connects Claude to an account at Kit, the email marketing service for creators. Each is named for a single subscriber: the first creates one, the second adds one to a form, and the third adds one to a sequence. The Kit MCP lists its bulk tools separately under names that begin with `bulk_`.